On Monday morning, several developers at a game studio report that Claude Code behaves differently than it did on Friday. Marcus, the IT administrator, suspects that someone altered the organization-wide configuration over the weekend. He wants to know who did it, from which machine, and what it looked like beforehand.

The audit events for Claude Code server-managed settings (the configuration that Owners on Claude for Teams or Claude for Enterprise set centrally in claude.ai) record exactly these details. Each event states what type of action took place, identifies both the account and the device behind it, and carries references to the value before the change and the value after it.

Marcus reads these events through the compliance API or audit log export. If his organization has no access yet, the Anthropic account team is the contact for it.